A new associate has the Claude for Financial Advisors plugin from Anthropic installed in Claude Cowork and doesn't know what to type to check whether a client's investments still match their plan. The portfolio-rebalance-review skill lists the phrases that trigger it:

- "portfolio review"
- "/portfolio-rebalance-review"
- "drift analysis"
- "rebalance [client]"
- "how is [client]'s portfolio positioned"
- "rebalance rationale"
- "map [client] to a model"

The bracketed word stands for the client's name, so the associate could write "rebalance the Harringtons" or type the slash command directly. Each phrase leads to the same skill, which reviews a client or household portfolio from performance through to a rebalance rationale memo.